**Throwing away a Claude Code background session's unpushed work**

Sometimes the commits in a background session's worktree aren't worth keeping. Check first that nothing there matters: the worktree itself, its commits and any uncommitted changes. If Claude Code's message (v2.1.260 or later) offers to discard them, take the step it gives. In agent view, that is `Ctrl+X` pressed twice on the row. A second refusal comes with fresh instructions to follow. At the shell, the step is the printed `claude rm` command with `--discard-unpushed`, for example:

```bash
claude rm 7c5dcf5d --discard-unpushed a1b2c3d000000000000000000000000000000000@0123456789abcdef0123456789abcdef
```